Is a reference file large enough to matter for spend? A developer working with the Claude API can answer that with a measured number instead of a guess, and without asking a model to generate a response. The facility for this is `count_tokens`, which returns the count with no inference run. It applies to prompts as well as files, which makes it the tool to reach for when sizing inputs during cost estimation.